Model coverage for classifier refusals, the Messages API responses in which a safety check declines the request, ranges from five to twelve models depending on the platform. Claude Models on Google Cloud and Microsoft Foundry (hosted on Anthropic) each list twelve. Amazon Bedrock (bedrock-runtime) follows with eleven, Claude Platform on AWS with nine and Amazon Bedrock with eight. Microsoft Foundry (hosted on Azure) has five. The status of the feature in the Messages API is Available on all of them.